Whether protected health information (PHI) is involved decides how a Claude Enterprise organization with zero data retention (ZDR) on Claude Code should reach Covered Models like Claude Fable 5. Three routes exclude PHI because Anthropic's Business Associate Agreement (BAA) doesn't cover them: a retention change through the Anthropic account team, a separate sandbox organization from that team, or a first-party (1P) API organization on standard retention. The route that keeps BAA coverage swaps ZDR for the HIPAA configuration on Claude Code (local mode) and Cowork (local mode).